# Worked example: tracing a Node.js status line script in Claude Code

Claude Code pipes JSON session data to a status line script, and the printed result appears at the bottom of the interface. Anthropic's multi-line example fills its first row with the cyan model name, directory name and git branch. This trace follows the second row, which holds a colored context bar, the percentage, the cost in yellow and the duration.

```javascript
#!/usr/bin/env node
let input = '';
process.stdin.on('data', chunk => input += chunk);
process.stdin.on('end', () => {
    const data = JSON.parse(input);
    const cost = data.cost?.total_cost_usd || 0;
    const durationMs = data.cost?.total_duration_ms || 0;
    const pct = Math.floor(data.context_window?.used_percentage || 0);

    const GREEN = '\x1b[32m', YELLOW = '\x1b[33m', RED = '\x1b[31m', RESET = '\x1b[0m';
    const barColor = pct >= 90 ? RED : pct >= 70 ? YELLOW : GREEN;
    const filled = Math.floor(pct / 10);
    const bar = '█'.repeat(filled) + '░'.repeat(10 - filled);

    const mins = Math.floor(durationMs / 60000);
    const secs = Math.floor((durationMs % 60000) / 1000);

    console.log(`${barColor}${bar}${RESET} ${pct}% | ${YELLOW}$${cost.toFixed(2)}${RESET} | ⏱️ ${mins}m ${secs}s`);
});
```

The `'data'` handler accumulates stdin, and `JSON.parse` runs in the `'end'` handler. Estimated cost comes from `cost.total_cost_usd` and elapsed time from `cost.total_duration_ms`, each defaulting to 0 through `?.` and `|| 0`.

Suppose the cost is 1.237, the duration is 754000 and `context_window.used_percentage` is 73.6.

- `pct` truncates to 73. A null value would have become 0.
- Dividing by 10 and flooring gives seven `█` blocks, and three `░` characters pad the bar to 10.
- Since 73 is at least 70 but under 90, the bar is yellow.
- `cost.toFixed(2)` yields `1.24`, and 754000 milliseconds becomes `12m 34s`.

Without colors, the row reads `███████░░░ 73% | $1.24 | ⏱️ 12m 34s`.

The color constants are ANSI escape codes. Node.js writes them with `\x1b`, while the Bash and Python versions use `\033`, as in `\033[36m` for cyan, `\033[33m` for yellow and `\033[0m` for reset.